Stripping thinking blocks is one fix for the Claude API's 400 error "The block is bound to a different conversation", and it is the alternative to setting `thinking.block_binding.prefix_mismatch_behavior` to `"drop_block"`. Remove the block that the error names. Also remove every `thinking` and `redacted_thinking` block that comes after it, both within that message and in all later messages. Retry the request, and keep the removed blocks out of subsequent requests.